**The wait tool isn't a prerequisite for `status`**

The wait tool (`type` `wait_20261101`) lets Claude wait for a slow tool's result, and the Claude API requires it in any request whose `messages` contain a running result or a late result. Using the `status` field alone doesn't trigger that requirement. Any tool that the application runs can give a first result with `status: "completed"` or `status: "failed"`, and such a call works without the wait tool in `tools`.